# Questions about MCP configuration in the TypeScript Agent SDK

**Can an app load a plugin but manage that plugin's MCP connections itself?**

Yes. Give the plugin's `SdkPluginConfig` entry `skipMcpDiscovery: true`, as in `{ type: "local", path: "./my-plugin", skipMcpDiscovery: true }`. The SDK then skips two things, the plugin's `.mcp.json` and its manifest `mcpServers`. It still loads the commands, agents, hooks and skills. The flag exists for applications that own those connections.

**How can one tool on an in-process MCP server be hidden from Claude?**

Add an `McpServerToolPolicy` entry with `permission_policy: "always_deny"` to the `tools` list of the server's config. Here `records` is the value returned by `createSdkMcpServer()`:

```typescript
mcpServers: {
  records: {
    ...records,
    tools: [{ name: "delete_record", permission_policy: "always_deny" as const }]
  }
}
```

Claude Code then drops the tool from Claude's context. A mod's own call to the tool can still run without approval.

**Does `bypassPermissions` bring the denied tool back?**

It does not. The removal applies in all permission modes, including that one.

**Which versions does this need?**

The policy list requires Agent SDK v0.3.301 and Claude Code v2.1.301 or later. Removing an `always_deny` tool from context requires Claude Code v2.1.324 or later.

**What does an `McpClaudeAIProxyServerConfig` contain?**

Its shape is `{ type: "claudeai-proxy"; url: string; id: string }`. All three fields are required: the fixed `"claudeai-proxy"` literal, a `url` string and an `id` string. It declares no `tools` field, unlike `McpSdkServerConfigWithInstance`, the in-process config whose `type` is `"sdk"`.